A baker with three shops wants a quarterly tax estimate and suggests just using the sales figure from her card reader account, since it is always up to date.

The tax-season-organizer skill in Anthropic's Small Business plugin does not allow that substitution. In quarterly mode, which covers US federal tax, the profit and loss report (P&L) comes from the ledger, meaning the accounting system, such as QuickBooks or Xero. Square's payments list gives gross card receipts for the period. The skill treats that list as useful only for cross-checking that the ledger's income line is not missing a location, and it tells Claude never to substitute it for the P&L.

The cross-check must cover all locations. Square's `ListPayments` called without `location_id` returns only the main location, so such a pull would show one of the baker's shops and miss the other two.